**Q: How is the deferred tax asset for carried-forward losses valued in the 3-statement-model skill?**

It is the ending net operating loss (NOL) balance multiplied by the tax rate. The skill's formula reference, in the model-builder plugin of Anthropic's anthropics/financial-services repository, defines the deferred tax asset (DTA) and its period change like this:

```
DTA - NOL Carryforward = Ending NOL Balance × Tax Rate
ΔDTA = Current DTA - Prior DTA
```

The NOL schedule describes an increase in DTA as a non-cash benefit on the cash flow statement and a decrease as a non-cash expense. In the same file's cash flow layout, ΔDTA is subtracted within cash from operations, with the note "increase in DTA = use of cash". The DTA itself appears among non-current assets on the balance sheet.